`mimeType` is an optional string on the `Icon` type in the Model Context Protocol (MCP) 2026-07-28 schema. It acts as a MIME type override for cases where the MIME type of the icon resource is missing or generic. Example values are `"image/png"`, `"image/jpeg"`, and `"image/svg+xml"`.

```json
{
  "src": "https://example.com/icon",
  "mimeType": "image/svg+xml"
}
```